An organization running a third-party (3P) deployment of Claude Desktop can give Claude the same standing instructions across Chat, Cowork and Code sessions by having text appended to the system prompt. The limit is 3,000 characters, and the text works as guidance for the model, so it should not be treated as an enforced control. Device management, a local configuration file and the bootstrap response can each deliver it. The key, introduced in v1.37937.0 on 2026-08-25, is `organizationInstructions`.